Ending a local trial of self-hosted Claude Managed Agents does not have to cost you your data. The single-machine Docker Compose stack, which is meant for development and not production, can be taken down so that only its containers go away, while the database and the volumes holding session files survive. In the terminal you use for Compose commands, that shutdown is:

```bash
docker compose down --remove-orphans
```